**Some of my scheduled tasks are off after Claude Desktop's automatic copy, and they all say Default model. Bug?**

No, both results are expected in Claude Desktop on third-party (3P). When the app automatically copies data from an earlier third-party configuration, each scheduled task normally keeps its on or off state. The exception is when you had already created a scheduled task under the new configuration. Your earlier tasks in that same tab, Claude or Code, can then arrive turned off. Go through them and turn on the ones you still need.

The model choice isn't carried over. Each copied scheduled task is set to **Default model**, so pick the model again for each task.